`BetaRunnableTool` in the Claude API's Java SDK takes its function as a lambda, which lets a tool use objects the application already has, such as a database client or an API wrapper. It belongs to the beta tool runner, which runs tools when Claude calls them. In this example `WeatherService` stands in for an existing application class, and `GetWeather` is an input class with public `location` and `unit` fields.

```java
WeatherService weatherService = new WeatherService();

BetaRunnableTool getWeather = BetaRunnableTool.of(
    GetWeather.class,
    input -> BetaToolResultBlockParam.Content.ofString(
        weatherService.currentWeather(input.location, input.unit)));
```